**What's the minimum sensible monitoring setup for agent sessions?**

First week running Claude Managed Agents. I'd like a short checklist so that a session doesn't sit stuck for days without anyone noticing.

**Answer:** For Claude Managed Agents (beta), set up these four things:

1. Subscribe to the webhooks that signal a session needs attention, such as `session.status_idled`, which fires when a session goes idle.
2. Verify the signature on every webhook delivery.
3. List your sessions on a schedule and check the idle ones. You can miss a webhook delivery, and this scheduled check covers that gap.
4. If your sessions use async tools, include `running` sessions in the scheduled check. With async tools, a tool call can wait for your answer while the session's status stays `running`.